Partway through a Claude Managed Agents session, an agent reading files within one package of a mounted GitHub repository may come across skills that it was not told about when the session began. This can happen because the session-start scan in the Managed Agents beta announces skills only from the repository root. The later arrivals come from a `.claude/skills` directory located elsewhere in the repository, for example in that package's subdirectory.